**Q: What does the validation dossier from the binder-gauntlet skill cover?**

The dossier, written as `dossier.md` in a Binder Gauntlet run, has nine sections, according to the guide in Anthropic's anthropics/life-sciences repository:

1. Binding evidence beyond the objective, with the controls' numbers beside the designs'
2. Function or blocker activity
3. Specificity and species cross-reactivity
4. Robustness
5. Native context
6. Developability per design
7. Interface metrics
8. Candidates set aside, and why
9. What was not checked, and why

The controls in section 1 are reference sequences, known binders and non-binders of the target, run through the same screen as the miniprotein designs.